build-tam, one of the skills in the Deepline plugin on the Claude marketplace, builds a Total Addressable Market (TAM) list. The work runs in three steps. It sizes the audience, then sources companies from ICP (ideal customer profile) filters, and finally finds contacts at those companies at scale.